**Preventing a committed policy file from starting charges**

Switching off usage credits won't stop these charges: they can begin and they keep going regardless. Running a policy with `mode: observe`, the preview mode, doesn't avoid them either. The charges cover the model runs that a policy file triggers, and they're billed to the organization's usage credits. The control that keeps every policy file from starting billing belongs to an Owner or Claude Ship admin, who can turn off Claude Approvals across the entire organization.